**My plan: one self-hosted Claude Managed Agents server, one Azure Key Vault, and secret names that start with each department's name so that support and finance stay separate. Sound right?**

Naming won't separate them. When the server keeps vault credentials in a secret manager, a single identity reads everything under the prefix, which is the name prefix that you reserve for the server. On Azure, a role covers a whole key vault.

If support and finance must not be able to reach each other's credentials, run a separate deployment for each. Every deployment needs its own prefix or key vault and its own identity. With Azure Key Vault, that means two deployments, two key vaults, and two identities.